**Whose profile becomes readable when an administrator answers the prompt**

If another administrator account approves the elevation prompt during setup of the Anthropic Sandbox Runtime (srt) Windows (alpha) sandbox, read access still goes to the profile of the user whose process started the install, and that user makes the grant. It happens unelevated, immediately after the elevated step, and is stored on disk. The caller learns the outcome from `profileGrant`, which takes one of two shapes:

```typescript
{ applied: true, userSid, result }
{ applied: false, reason }
```

The step belongs to `windows-install`, or `installWindowsSandbox()` / `installWindowsSandboxAsync()` from code.